Get Artifact Activity is a beta organization analytics endpoint in the Claude API, called as `GET /v1/organizations/analytics/artifacts`. It reports artifact-creation activity for the calling organization on one given day, and it breaks the results out by MIME type, which appears in each row as `artifact_type`. The day is chosen with the `date` query parameter, and the request needs an API key with the `read:analytics` scope.

```bash
curl -G https://api.anthropic.com/v1/organizations/analytics/artifacts \
    -H "Authorization: Bearer $ANTHROPIC_API_KEY" \
    -d 'date=2026-09-01'
```